**When an MCP SDK bug blocks connecting, messaging or the core primitives**

Suppose a bug in a Model Context Protocol (MCP) SDK keeps a connection from being established, stops messages from being exchanged, or makes tools, resources or prompts (the core primitives) unusable. Each of these blocks a basic MCP operation. The SDK tier labeling rules call such a bug a core functionality failure, and an actionable issue of this kind is given the critical priority label `P0`.